**Q: What happens with permission errors or locked-down columns in a skill generated by data-context-extractor? Is there a spot for that kind of help?**

There is, inside the Troubleshooting section of the template. The data-context-extractor skill, from the data plugin in Anthropic's anthropics/knowledge-work-plugins repository, divides Troubleshooting into three parts. Common Mistakes lists each mistake with an explanation and the correct approach. Access Issues gives a workaround for permission errors on a table and an alternative approach for PII-restricted columns. Performance Tips completes the set.

The Access Issues part looks like this before its placeholders are filled:

```markdown
- If you encounter permission errors on `[TABLE]`: [WORKAROUND]
- For PII-restricted columns: [ALTERNATIVE_APPROACH]
```